To learn whether Claude is active in a given Slack channel, a developer at a drone-mapping company has been posting test messages and waiting for a reply. She would prefer an answer from Terraform.

The Anthropic Terraform provider has one for Claude Tag, whose API is in beta for Claude Enterprise organizations only. Use the `anthropic_beta_claude_tag_slack_channel` data source, give it the argument below, and read `settings.enabled`:

```hcl
include_inherited = true
```

The argument matters because it returns the settings that apply after inheritance, whereas the default read returns what the channel itself stores. A channel with no stored `enabled` value inherits one. The check is useful ahead of a removal, since the API normally refuses to remove a channel where Claude is on and returns `slack_channel_enabled`.